# Questions and answers: secrets and access for Claude apps gateway on Google Cloud

*Which secrets does the Google Cloud example need?*

It stores four in Secret Manager, readable by the `claude-gateway` service account through `roles/secretmanager.secretAccessor`.

| Secret | Contents |
| - | - |
| `gateway-jwt-secret` | output of `openssl rand -base64 32` |
| `gateway-oidc-client-secret` | the OAuth client's secret from Google Cloud Console |
| `gateway-postgres-url` | the Cloud SQL connection URL |
| `gateway-config` | the complete `gateway.yaml` |

*How do they reach a Cloud Run container?*

The `--set-secrets` flag delivers them in the example's deploy command, which uses internal-only ingress and is not a supported production deployment:

```bash
gcloud run deploy claude-gateway \
  --image="${REGION}-docker.pkg.dev/${PROJECT_ID}/claude-gateway/gateway:<version>" \
  --region="$REGION" \
  --service-account="claude-gateway@${PROJECT_ID}.iam.gserviceaccount.com" \
  --min-instances=1 \
  --max-instances=8 \
  --timeout=3600 \
  --ingress=internal \
  --network="$VPC" --subnet=cc-gateway-subnet --vpc-egress=private-ranges-only \
  --set-secrets=/etc/claude/gateway.yaml=gateway-config:latest,GATEWAY_JWT_SECRET=gateway-jwt-secret:latest,OIDC_CLIENT_SECRET=gateway-oidc-client-secret:latest,GATEWAY_POSTGRES_URL=gateway-postgres-url:latest \
  --no-invoker-iam-check
```

The config file mounts at `/etc/claude/gateway.yaml`. The remaining three become environment variables, because mounting multiple secrets into a single directory is not possible on Cloud Run. The config refers to them as `${GATEWAY_JWT_SECRET}`, `${OIDC_CLIENT_SECRET}` and `${GATEWAY_POSTGRES_URL}`.

*Is GKE the same?*

No. The Secret Manager CSI driver mounts the secrets as files, and the references become `${file:/secrets/jwt-secret}`, `${file:/secrets/oidc-client-secret}` and `${file:/secrets/postgres-url}`.

*Why does the command disable the invoker IAM check?*

Clients of Claude apps gateway present no GCP token, so Cloud Run has to let their requests through unauthenticated. The gateway's OpenID Connect sign-in then authenticates them inside the container, admitting the domains in `allowed_email_domains`. `--ingress` should remain set to confine the service to the corporate network.